An office administrator at an architecture firm, Hannah owns both a work desktop and a personal laptop. She saw a notice that a Claude feature she used was being shut down, and she needs to know where to go to keep her data and how long she has.

The feature is Dispatch in Claude Cowork, retired according to Anthropic's Claude changelog entry of December 11, 2026. To save her Dispatch data, Hannah opens Settings > Desktop app in the Claude Desktop app, and she must do it on the computer she used with Dispatch. If she ran Dispatch on the work desktop, that is the machine to use. The save options are there for a limited time: they stay for at least 30 days after her retirement notice appeared.